**The Go tool runner resends the full message history on every request, right? That's how I've always pictured it.**

Only if you ask it to. By default, the tool runner in the Anthropic Go SDK, which runs the loop between Claude and your tools, keeps its conversation in a message thread. Sending the whole history with each request is the opt-in behavior, and you choose it at creation time with `DisableThread`:

```go
runner := client.Beta.Messages.NewToolRunner(tools, anthropic.BetaToolRunnerParams{
	BetaMessageNewParams: params,
	DisableThread:        true,
})
```

The choice also affects what you may edit later. With the default thread, `System` and `Tools` cannot change during a run. They become changeable only on a runner that has `DisableThread` set.